**My manager wants a dashboard of Claude Code spend alongside the terminal type people use. Is the session transcript part of the Compliance API the right feed?**

It is not. The Compliance API session endpoints for Claude Enterprise, both local (sessions on users' machines) and remote (sessions in the cloud), omit two kinds of data: token usage and cost, and host and device metadata such as terminal type and workspace paths.

OpenTelemetry logging, available for Cowork and Claude Code, provides both kinds, so it fits this dashboard. It streams to an OTLP collector that you run. If the spend figures turn out to be all you need, token usage and cost are also available through the Claude Enterprise Analytics API.